Diagnosis of ``unexpected `tool_use_id` found in `tool_result` blocks``, a 400 error of the Claude Messages API, begins with a lookup. Take the `tool_use_id` of the rejected result and search the request's `messages` for a `tool_use` block with that value as its `id`. A match shows that the call's first result was final, so the call never became async and the rejected block is a second result. Drop that late result. A first result without `status` counts as final.